Entities, events and properties each give their name to a "manage" tool: `manage_amp_entities`, `manage_amp_events` and `manage_amp_properties`. Data taxonomy and entities each give their name to a "search" tool: `search_amp_data_taxonomy` and `search_amp_entities`. Entities are therefore named in both groups. These five tools are part of the Amplitude connector for Claude, which is listed in the Claude marketplace.